A fishing-charter app's developer is tidying up after a database restore, and two trip-log sessions won't go away. One is `running`. The other is `idle` with a message waiting in its queue.

Self-hosted Claude Managed Agents refuses to archive or delete a `running` session, and it can refuse to archive an `idle` one that holds a queued message. Interrupting the session is the wrong fix, because the agent can then answer a queued message again. The developer pauses the session's agent, waits until the agent is `paused`, and retries.

That extra pause may be temporary. Suppose the agent list was read before the restore, this agent wasn't noted there as `pausing` or `paused`, and the developer didn't archive it. The agent is then unpaused once the last archive and delete are finished.